A continuous-improvement lead wants the morning report to run on a timer before anyone arrives, and he asks whether the online page will be fresh at shift start. The Claude for Manufacturing plugin does not promise that. Its `live-dashboard.md` states that unattended publishing is unverified: whether a session started by a schedule, with nobody watching, can publish and update artifacts has not been tested. Until it is, a scheduled pulse run (the `morning-plant-pulse` skill, which publishes the Operations Command Center) checks for the publish tools like any other run. When they are absent it falls back, producing the page in the conversation and saying that the dashboard was not updated. Skills are told, "Never claim a scheduled run published anything," because only the run's own tool results say what happened.